For an energetic, creative presentation, Anthropic's theme-factory skill offers a warm and vibrant look that takes its inspiration from golden hour sunsets. That theme is called Sunset Boulevard. Its definition is a Markdown file in the anthropics/skills GitHub repository, at the path `skills/theme-factory/themes/sunset-boulevard.md`, inside the skill's `themes` folder.